An agent that discovers a proof tends to cling to the scaffolding it built along the way, which makes it a poor choice for writing the proof up. Anthropic's math-olympiad plugin, published in the claude-plugins-official repository on GitHub, works from that premise. It hands the write-up to a different agent that took no part in the discovery, and it does so only after verification has confirmed that the proof is correct. The reference file `presentation_prompts.md` calls this step the presentation pass.